`CMA_RISK_DETECTION__SERVE` is the variable form of `risk_detection.serve`, which determines whether a self-hosted Claude Managed Agents server offers risk detection, the feature that flags risky agent sessions. Its default is on if the server can run the feature, and `false` turns it off. On Docker Compose and Kubernetes, use the settings file instead of the variable.

```yaml
risk_detection:
  serve: false
```

Setting `serve: true` yourself prevents startup when `retention_age` is under `672h`, when the server is set up for several tenants, or when a `mail` section sets only one of `mail.username` and the password.